**The meta-summary's six-part format**

The final meta-summary prompt in the Claude Cookbook guide "Summarization with Claude" (August 7, 2024) merges summaries of individual text chunks, and it lists the same six headings that those chunk summaries used: parties involved, property details, term and rent, responsibilities, consent and notices, and special provisions. It asks for bullet points nested inside an XML header for each heading. Anything the document does not explicitly state is to be noted as "Not specified". The prompt includes this format example:

```
<parties involved>
- Sublessor: [Name]
// Add more details as needed
</parties involved>
```